**Walkthrough: moving a config file from role names to role IDs in Claude Enterprise**

Suppose an internal tool keeps a list of Claude Enterprise custom roles to watch, and the list was typed from the labels visible in claude.ai. Names are a weak key for this purpose. The Admin API reports a role's name in `display_name`, and for a role that Anthropic provisioned, that value can differ from the claude.ai label and Anthropic might change it later. The `id` is the field to store for a lasting reference.

**Step 1: print the catalog.** `GET /v1/organizations/rbac_roles` returns the organization's custom roles and requires the `read:members` scope. In Python:

```python
client = anthropic.Anthropic()

for role in client.beta.organization.rbac_roles.list(limit=20):
    print(f"{role.id}: {role.display_name}")
```

Each entry is an `rbac_role` object like this one:

```json
{
  "type": "rbac_role",
  "id": "rbac_role_01CdEfGhIjKlMnOpQrStUv",
  "display_name": "Engineering base",
  "created_at": "2026-03-18T10:01:42Z",
  "updated_at": "2026-05-02T08:55:09Z"
}
```

**Step 2: match entries by hand, once.** Pair every label in the config file with a row of output. Expect the Anthropic-provisioned roles to need the most attention, because their text may not line up.

**Step 3: store the IDs.** Replace "Engineering base" in the file with `rbac_role_01CdEfGhIjKlMnOpQrStUv`, and do the same for the rest.

**Step 4: resolve names at display time.** When the tool needs something readable, it fetches the role with `GET /v1/organizations/rbac_roles/{rbac_role_id}`, again under `read:members`:

```python
role = client.beta.organization.rbac_roles.retrieve("rbac_role_01CdEfGhIjKlMnOpQrStUv")

print(f"id: {role.id}")
print(f"display_name: {role.display_name}")
```

After a rename the tool prints the new `display_name`, and the config file stays as it is.